Aroha is restyling the sign-in page and the checkout of a skincare brand's StoreConnect shop. She keeps stalling on the same two questions: what each input screen is officially called, and which fields she is able to put on it.

The StoreConnect Agent Skills plugin for Claude has a skill for this, `storeconnect-forms`, whose subject is StoreConnect storefront forms. It covers the Liquid form tag used in StoreConnect templates, and it covers registered form names and usable fields, which are the two things Aroha lacks. The forms in its scope include login, register, account, add-to-cart, cart, the four checkout steps, vouchers and promo codes. Her sign-in page corresponds to login, and her checkout work spans those four steps, so a single skill covers both parts of the restyling.